When Claude needs to reach a company's own business logic, internal APIs or proprietary data, the developer defines the tool and takes on two duties. The first is executing each call. The second is running the agentic loop, the repeated cycle of receiving Claude's tool requests and returning results until Claude stops asking. In the Claude API, this approach is called user-defined client tools.